In March, a camping gear brand tried a fresh certificate setup for the MCP tunnel between Claude Enterprise and its returns system, hit trouble, and undid the change. Now a token has leaked, and the engineer assumes that the abandoned setup can be left out of the audit.

It may need to be included. The leak check builds a list of the certificate authorities (CAs) that should be on the tunnel, covering any that a proxy might still serve. After going back to the old CA, the question is whether some proxy, including one on an added host, might still serve a certificate from the new CA. If so, the new CA's fingerprint is added to the list.

Nobody can confirm that the brand's added host picked up the rollback, so the engineer adds that fingerprint, with the Owner helping, before the Owner compares the list with **Certificates**.